Priya runs a support agent on autoscaled workers and copies its conversations into a database that occasionally refuses a write for a moment. She had begun wrapping every write in her own retry loop.

The Claude Agent SDK already retries. When she gives it a `SessionStore`, an adapter whose `append()` method mirrors session transcript entries to her backend, the mirror writes are best-effort. If `append()` rejects, the SDK tries the same batch up to two more times with a short backoff, so a batch gets at most three attempts in total.

Timeouts are the exception. An `append()` call that times out is not retried, because the original call may still land. Priya should expect three tries when her database returns errors, and no second try when a write hangs until it times out.